Hassan administers projects in both Google Cloud and Azure and wants Claude Code to take an inventory. Both command-line tools act as if he weren't logged in, and his first idea is to give Claude write access to their configuration folders.

That idea is unsafe. Claude Code's Bash sandbox hides the saved credentials of `gcloud` and `az` by default, but writes to `~/.config/gcloud` or `~/.azure` should not be allowed: a sandboxed command could leave code there that the tool later runs outside the sandbox.

The right fix is to add the specific commands he needs to the `sandbox.excludedCommands` list:

```json
["gcloud projects list", "az account show"]
```

Commands in that list run outside the sandbox with Hassan's full access, so he lists only the ones that the inventory requires.